A multi-agent system can pay the token costs of running several agents and still miss out on the speed benefit. Anthropic says this happens when a lead agent's subagents execute in sequence, each waiting its turn, which is how they run if they have not been explicitly parallelized. Sequential execution of this kind limits throughput, and Anthropic counts it among the places where the orchestrator-subagent pattern struggles.